**Cloud gateway** is a button on the sign-in screen of the Claude Code VS Code extension. Clicking it selects your organization's Claude apps gateway as the way to sign in. After the click, you check the gateway's identity against what your administrator published, and then check a code in your browser. Signing in this way from the chat panel requires Claude Code v2.1.316 or later, and the gateway URL must be set on your computer beforehand.